Sometimes a user finishes signing in through the browser, returns to Claude Desktop, and is asked to sign in again right away. In a deployment where an organization's bootstrap server supplies configuration, this usually points to that server rejecting the request. One possibility is an audience problem, where the requested scope yields a token whose `aud` the server does not validate; that corresponds to status `401`. The other is a user who proved their identity but lacks the entitled group or role, which corresponds to status `403`.